Some C# code needs both the HTTP headers of a Claude API reply and the parsed message. The Claude C# SDK provides both from a single call: the program receives the HTTP response first, inspects it, and afterwards turns it into a `Message` with `Deserialize()`. To get the HTTP response, insert `WithRawResponse` between the client and `Messages`.

```csharp
using var response = await client.WithRawResponse.Messages.Create(new MessageCreateParams
{
    Model = "claude-opus-5-6",
    MaxTokens = 1024,
    Messages = [new UserMessageParam { Content = "Hello" }],
});

Console.WriteLine(response.RequestID);

Message message = await response.Deserialize();
Console.WriteLine(message.ID);
```